A therapist-training program's office manager, Ingrid, noticed that her developer's dashboard could not match meeting notifications to the meetings it had created. The instructors all host in their own fixed personal rooms, which Zoom calls the Personal Meeting ID, or PMI. The API Architecture guide in the Zoom plugin's rest-api skill describes the mismatch. When a user creates a meeting with their PMI, the Zoom API returns a unique meeting ID in the response, yet webhook events for that meeting still reference the PMI. A dashboard that stores only the returned ID will therefore see a different number arrive in the webhooks. The guide's instruction is to use the PMI when passing IDs to API endpoints for PMI-based meetings, so the developer should keep the instructor's PMI and send that.